**A server the proxy refuses to reach**

`IP validation failed` keeps appearing in the logs at an orchard cooperative, where a developer is exposing a harvest-inventory MCP server to Claude Enterprise through an MCP tunnel. The server's IPv4 address lies outside the RFC 1918 private ranges, and he is about to renumber the whole subnet.

Renumbering isn't required. The tunnel stack's proxy, which connects to MCP servers, allows only those private ranges by default, but you can allow another address range.

For changes to how the stack behaves, a Claude Enterprise MCP tunnel is configured through proxy settings and chart values, and Anthropic's Configuration reference lists both. Chart values concern the Helm chart used to deploy on Kubernetes. Docker Compose on a Linux host is the other setup path. One limit stays in place: the proxy reaches MCP servers over IPv4 only.